**Tracing where a locally kept token travels**

Tomasz, a site reliability engineer, is drawing a data-flow map for his team's Claude Tag setup, where Slack requests run in a self-hosted environment. He needs to mark whether the monitoring token kept on the proxy's side ever reaches Anthropic.

The self-hosted Agent Proxy adds credentials to a session's outbound requests. A secret from the proxy's secrets file, or a Google Cloud ID token the proxy creates, isn't sent to Anthropic except in two cases:

- The entry's `allowed_hosts` includes an Anthropic host.
- A response gives the secret to the session. A service can repeat it in a response, and a call that uses the proxy's cloud identity can return it.

What the session reads can reach Anthropic, such as in its transcript. Tomasz therefore checks the entry's `allowed_hosts` and whether the monitoring service repeats the token in its responses.